`BetaToolsetCallContext` is the first parameter of the member methods in a subclass of `BetaAbstractBrowserToolset20260801`, the beta base class for a Claude browser use driver in the Python and TypeScript SDKs. Members are the browser actions, such as `navigate`, `screenshot`, and `left_click`. The second parameter is that member's typed input. TypeScript declares members `protected override async` and leaves their names in snake_case. Below, `backend` is your own browser automation wrapper.

```typescript
protected override async left_click(
  ctx: BetaToolsetCallContext,
  input: BetaBrowserLeftClickInput
): Promise<void> {
  await this.backend.click(input.target, input.tab_id);
}
```